Identity & Access is an admin permission area in Claude Enterprise custom roles, effective for members whose role is "Custom." At View, it shows SSO and SAML configuration, verified domains, domain memberships, the IP allowlist, session settings, group definitions, role definitions, and provisioning settings. At Manage, the member can edit SSO, manage domains, edit the IP allowlist, edit session settings, create and edit groups and roles, and configure provisioning. Manage lets members expand their own access, so it should be kept for trusted security and IT administrators.